A repository copy made with `cp -al`, or a git-new-workdir layout, has a `.git` folder that is a link or contains hard links, and Claude Code turns such checkouts away. Switching to a plain clone is the advised fix. The refusal was introduced on November 12, 2026, in Claude Code 2.1.323, and it happens at worktree creation.